Sofia administers developer laptops at a design agency. A vendor's setup instructions give her a JSON snippet for Claude Code in which the `type` is `streamable-http`. Every example she has used so far said `http`, so she has been editing vendor snippets by hand before sharing them with the team.

That edit is unnecessary. When MCP (Model Context Protocol) servers are configured for Claude Code through JSON, the `type` field accepts `streamable-http` as an alias for `http`. This holds in `.mcp.json`, in `~/.claude.json` and with `claude mcp add-json`. The MCP specification calls this transport `streamable-http`, so configurations copied from a server's documentation work without modification. These two values select the same transport:

```
"type": "http"
"type": "streamable-http"
```

Sofia should keep the `type` field in place, though. Claude Code reads an entry with no `type` as a stdio server, and it skips an entry that has a `url` but no `type`.